**I forgot to enable async tools at session creation. Is there a fix?**

*I started a long Claude Managed Agents session from the Python SDK and only afterwards realized I wanted the agent to keep working while its tool calls run. What's the patch call?*

There is no such patch. Async tools, the mode in which the agent continues while calls are open, are decided once, when the session is created, and no session update switches them on or off. To get them, create a new session and pass the field:

```python
session = client.beta.sessions.create(
    agent=AGENT_ID,
    environment_id=ENVIRONMENT_ID,
    async_tools={"type": "enabled"},
)
```

The same rule holds in reverse: a session created with `{"type": "enabled"}` keeps async tools, so decide before you call `client.beta.sessions.create`.